**Q: I'm filling in an evaluation checklist for Anthropic's C# SDK. Three rows are still blank: Microsoft.Extensions.AI support, function invocation through it, and Managed Agents. Yes or no on each?**

All three get a yes, and one needs a footnote. Anthropic's official C# SDK for the Claude API integrates with `IChatClient`, the chat client interface from Microsoft.Extensions.AI. That integration includes function invocation, which settles your second row as well.

Managed Agents is the row to annotate: the C# SDK supports it, but that support is in beta. If your checklist has a maturity column, write "beta" there rather than a plain yes. You may also want a row for tool use in general, which the C# SDK supports via the Messages API.